On the train to a client meeting, a real estate agent spots a wrong square footage in the deck she made with Claude on her laptop. She has only her Android phone.

She can fix it from there. The deck is a Claude artifact, and in Claude for Android and Claude for iOS, users can ask for an artifact, view the result, and edit docs, decks, designs, and sheets.

Beyond the mobile apps, artifacts are available in Claude on web and desktop, in Claude Code, and at claude.ai/design for standalone Claude Design until it closes. They aren't available through third-party cloud platforms, so a colleague who reaches Claude only through such a platform can't use artifacts there.